How often a stage runs determines which Claude model it gets in the Claude Cookbook guide "Content policy enforcement with Claude". Turning policy prose into rules is needed once whenever the policy changes, so the guide assigns Opus to compilation. Reading fields out of a submission is needed for every single piece of content, one call each, so that work scales with volume and is given to Sonnet. In the Python pipeline, this per-item stage is `pipeline.extract_fields`.